When an application needs content filtered or moderated, Claude can carry out that work, covering both filtering and general moderation. A developer building this on Claude Platform can look for techniques and best practices in the use case guide that Anthropic devotes to the subject, the content moderation guide.